# Decision guide: basic or multi-shot summarization with Claude

The Claude Cookbook summarization guide, whose Python examples call `claude-sonnet-5-5` through the Claude API, begins with two prompting styles. Both open with the same instruction: "Summarize the following text in bullet points. Focus on the main ideas and key details:".

**Is a simple overview enough?** The basic prompt, made of that instruction, the document and a request for `<summary>` tags, delivers one. For legal or financial material it may fall short, because it might not capture every nuance those documents call for.

**Does the layout have to stay the same from run to run?** With the basic prompt, running the `claude-sonnet-5-5` request again gives no standard, formalized output. Three costs follow: the summary is harder to read, it is harder to trust because a missed point is difficult to notice, and it is trickier to use in a real-world setting.

**Do you have examples of good summaries?** If so, use multi-shot learning, also called few-shot learning, which means appending already summarized documents to the prompt. The examples help the model understand what result you want and bring some structure to the output. The cookbook version appends 3 of them, and the format of the request stays essentially as it was.

**Does your prompt contain few other instructions?** Add "do not preamble". The phrase limits the output to the answer itself and leaves out the conversational opening. It is particularly important when the prompt has no other instructions, and the multi-shot version includes it.

| Need | Choice |
|---|---|
| Simple bullet summary | Basic prompt |
| More structured output | Append example summaries |
| Answer with no conversational lead-in | Add "do not preamble" |